A game studio's asset pipeline agent estimates prompt size by adding up its own messages and tool output. Since lighting bakes began returning their results later, the estimate falls below the input tokens that requests actually use.

Token counting on the Claude Platform supports async tools and follows the same rules as a Messages request. Async tools let the app answer a slow call with `status: "running"` and send the outcome afterward as a late result. The API adds short text of its own to running results and late results, including one or two tokens per line of output in a late result, and the homemade tally misses it.

Replace the estimate with a token count of the request. That count covers the wait tool declared in `tools`, the text that the API adds to results, and any call that Claude still receives after a compaction summary.